**How do files get into and out of a session on a self-hosted Claude Managed Agents server?**

*I just got our own Managed Agents server running. My agent needs some input data, and I want its results back afterward. What are my routes?*

You have two routes on a self-hosted Claude Managed Agents server, and both work in either direction. One is the working directory of the sandbox, the place where the session's tools run. The other is the Files API. Data reaches a session through one of these and leaves it through one of these, so plan both your inputs and your result collection around the sandbox's working directory or the Files API.